An instructional coach once compared a teacher's plan with three leveled handouts and found the second question phrased four ways after several rounds of edits. He asks how a Claude-made set avoids that.

In the `k12-lesson-differentiation` skill (anthropics/k12-teacher-skills), task text is registered once in the `shared` block of `differentiation.json`, the file from which the teacher plan and three tier worksheets are made. Every tier document must pull that text in with a `from_shared` block:

```json
{"type": "from_shared", "key": "t2", "label": "2"}
```

The skill forbids re-typing, rewording or splitting task text into a document's own blocks. The aim is that the plan and all three tiers stay verbatim-consistent, and the reason the skill gives is that "reworded tasks drift apart in revision."